The Astronomer Data Agents plugin for Claude includes an Airflow MCP (Model Context Protocol) server. As the plugin's marketplace listing describes it, this server provides full REST API integration with Apache Airflow in four areas: management of DAGs (Airflow's pipeline definitions), triggering, task logs, and system health monitoring. The server ships as part of the plugin, alongside its data engineering skills.